**Finding the OpenSSH client that Claude Desktop will pick**

With no `sshClientPath` configured, Claude Desktop on Windows takes the first usable OpenSSH client it finds, searching the `PATH`, next `%SystemRoot%\System32\OpenSSH`, and last `%ProgramFiles%\OpenSSH`. Usable means a version string beginning with `OpenSSH_for_Windows_` at 9.4 or higher. A manual check follows the same order, from a Command Prompt under the user's own account. The `PATH` check is `ssh -V`, and if it shows something else, this command is run inside each folder in turn:

```
ssh.exe -V
```